# A session from launch to resume: what Claude Code 2.1.281 changed at each stage

The changes below, all from release 2.1.281 of Claude Code, are arranged in the order a user would meet them in a session.

**Launch.** Interactive startup is faster. Git reads, startup telemetry and the Bedrock/Vertex model-upgrade checks no longer run before the first frame appears.

**Startup notice.** Claude Code shows a notice when CLAUDE.md, an instruction file, is large. That notice now also counts instruction files together, so a setup made of many mid-sized files and @-imports is caught too.

**Choosing a command.** In the `/` menu, a skill synced from claude.ai appears under its short name instead of `anthropic-skills:<name>`, provided no other command uses that name. `/skills`, `/context` and the `/plugin` Installed list follow the same rule.

**Running out of room.** Some sessions are dominated by one very large first prompt. When such a session hits "Prompt is too long", recovery now summarizes that prompt on its own; it is no longer left out of the summary.

**A denied command.** In auto mode, where a permission classifier reviews actions, the denial message was improved so that Claude takes a denial to cover the outcome and not just the exact command.

**Resuming later.** Very long sessions that have been compacted resume more quickly, most noticeably through the Agent SDK and Claude Desktop. If the session resumes in a new process, auto mode's permission classifier can reuse the prompt cache it built earlier rather than rewriting it.